A developer is moving a game studio's spending report for its dialogue generator off the older `GET /v1/organizations/cost_report`. The old report grouped by `description`; the new one should break costs down by model, team workspace and kind of token.

Claude Platform's Usage and Cost Analytics API (beta) drops the `description` grouping. It accepts up to five `group_by[]` dimensions, such as `model` and `workspace_id`. `GET /v1/organizations/analytics/cost` can additionally split by `cost_type` and `token_type`, and these two don't count toward the five. The studio can group by model and workspace, split by `token_type`, and still have three dimensions free.

Any dimension left out of the grouping comes back as `null`, so `api_key_id` will be `null` in this report and the parser should allow for it. Every filter works on both `/cost` and `/usage`, so one set of filters can produce matching token and cost tables.